Going back to the prompt that first introduced blocked content is how a developer resumes work in Claude Code after the organization's AI security server, called through Inference hooks (Claude Enterprise), returns a deny. Later requests carry the whole conversation, so the content has to leave it. The developer picks that original prompt, chooses **Restore conversation** when the choice appears, and gets the prompt back in the input field to edit or clear. The command that opens this is `/rewind`, while `/clear` begins again from scratch.